The Base44 connector covers work on apps that already exist as well as the creation of new ones. Its claude.com marketplace listing names three such activities: querying an app's data, updating entity schemas, and iterating on existing projects. All three, the listing says, can be done "without ever leaving Claude". Base44 is described in that listing as an AI-powered app builder.